Yuki is building a tool that extracts slides from conference talks given over Zoom. She asked for video, assumed the shared slides would come with it, and got no slides.

Zoom Realtime Media Streams (RTMS) selects media with a bitmask, a single number formed by combining values with bitwise OR. The zoom-rtms skill in the partner-built Zoom plugin (GitHub repository anthropics/knowledge-work-plugins) gives the values: Audio is 1, Video is 2, Screen Share is 4, Transcript is 8, Chat is 16, and All is 32. The skill stresses that Screen Share is separate from video, which explains Yuki's missing slides.

Its worked example combines audio and transcript as `1 | 8`, which equals `9`. By the same rule, Yuki gets camera video and shared screens with `2 | 4`, which equals 6, or she can use 32 for all media types.